A mobile fitness app reaches Claude by three routes: a chat screen, a background summarizer, and a legacy gateway. The developer suspects that one route loses the value identifying which gym a request is for, but nothing ever errors.

That value is a user profile ID, the `uprof_` identifier sent in the `anthropic-user-profile-id` header to attribute traffic to an end customer. Because the Claude API rejects a malformed ID with a `400`, a deliberately bad value makes a simple probe.

For each route, the developer sends one request with a malformed ID such as `not-a-profile`, then the same request with a real ID. If the first returns a `400` and the second succeeds, the API reads the ID on that path. If the first succeeds, the API isn't reading the ID there, and the developer should look for missing code or a gateway that drops the header.